**Which TypeScript package keeps the old key header?**

Only Foundry does, among the packages described here for Claude API version `2026-10-21`. With the TypeScript Anthropic SDK v1, a key supplied as the `apiKey` option or `ANTHROPIC_API_KEY` travels in `Authorization`, sharing the header that `authToken` uses. A key supplied to `@anthropic-ai/aws-sdk` through `apiKey` or `ANTHROPIC_AWS_API_KEY` makes the same move, and `@anthropic-ai/bedrock-sdk` had bearer tokens for `apiKey` beforehand. The one whose `apiKey` continues as `X-Api-Key` is `@anthropic-ai/foundry-sdk`.